Read, Grep and Glob, as they appear in the prompts of Anthropic's Clinical Trial Forecast skill, stand for the sub-agent's own file tools: reading a file, searching file contents and listing files by pattern. A sub-agent that lacks such tools uses bash with `cat`, `grep` and `ls`. The shell is not a way to the web, though. The skill forbids reaching websites from code, whether by `curl`, `python` or any other command, so outside sources come only through the tools the person allowed.